**Claude Science > Check for App Updates…** let a member update the Claude Science desktop app (now closed) on a Mac even when the member's account couldn't write to the app or its folder. In that situation, Claude Science running in its own window didn't check for updates in the background. Choosing the menu command still worked, and macOS then asked for an administrator's password to install the update.